**Q: One API key, one Claude bill, so one workload to optimize. Am I missing something? We run a live search assistant plus an overnight tagging job.**

You have two workloads. The key they share doesn't merge them: an interactive path and a nightly job are separate traffic classes in a Claude API cost audit.

Each class gets its own cost profile, its own ranking of cost levers and its own validation. Cost per task is computed separately for the assistant and for the tagging job, because a figure blended across classes means nothing. An eval follows the same boundary, so one built for the overnight job doesn't clear a tradeoff such as lower effort on the assistant.